To stop a real-estate listing agent from editing published prices, its developer freezes it, removes the offending tool from the agent's configuration, and assumes the problem is gone. It isn't gone for conversations already under way. On a self-hosted Claude Managed Agents server, a session holds on to the set of tools that it had when it began, so changing the agent leaves existing sessions with the old tool.

There are two fixes, and both come before unpausing. The developer can update the tools of every existing session while the agent's `status.type` is `paused`. Alternatively, a session can be archived. Archiving is irreversible and can cost the session its `/workspace`, so files worth keeping should be copied out first.